When both sharing toggles for skills are off in a Claude Team or Enterprise organization, members see no way to share a skill with others. Skills are the add-ons that give Claude specialized knowledge and workflows. The fix belongs to an organization owner, who opens Organization settings > Skills and switches on at least one toggle: Skill sharing, or the Enterprise-only toggle for sharing with groups. With custom roles in use, the member's role must also include Share skills with groups. These are the conditions for displaying the "Share" button.